Under `policy_mode: layered`, the Claude apps gateway adds deny-lists and hook arrays together across every policy that matches a user. If one group's policy puts `WebFetch` in `permissions.deny` and another group's policy puts `WebSearch` there, a member of both groups is denied both tools. The mode is set beside `policies` in the `managed` block of `gateway.yaml` and needs Claude Code v2.1.316 or later on every gateway replica.